**Q: When I inline a skill in a Claude for Office bootstrap response, I don't have to say whether it's a zip or plain text, do I?**

Correct, the add-in detects which on decode. The `skills` array in the bootstrap response (the per-user JSON from your hosted endpoint) lists the skills loaded for that user. Each entry has a `name`, an optional `description` shown in the skill picker, and either `content` or `url`. Set one or the other.

`content` holds base64 bytes of either a zip, which is a full skill bundle with `SKILL.md` and assets, or the raw `SKILL.md` text:

```json
{
  "name": "compliance-check",
  "content": "IyBDb21wbGlhbmNlIGNoZWNrCgpSZXZpZXcgdGhlIGRvY3VtZW50IGZvci4uLg=="
}
```